**Q: Method and path for fetching one API key through Anthropic's Admin API?**

Send a `GET` request to `/v1/organizations/api_keys/{api_key_id}` on `https://api.anthropic.com`. That is the Admin API's Retrieve API Key endpoint.

Its one path parameter is `api_key_id`, a string holding the ID of the API key you want to look up. For a key whose ID is `apikey_01BcDeFgHjKmNpQrStUvWxYz`, the request line is:

```
GET https://api.anthropic.com/v1/organizations/api_keys/apikey_01BcDeFgHjKmNpQrStUvWxYz
```

Put the key's ID in the path, not its secret value. The call must be authenticated with an Admin API key, and the response describes the key without ever revealing its secret.